**Q: Honestly, I'm mostly curious about Claude doing things on its own, like coding or operating a computer. Is any of that in the Bedrock course on Claude Academy, or is it all API calls?**

The Agents module is the part to look at. In the Claude Academy course "Claude with Amazon Bedrock", it is the last module before the final assessment. For the coding side, its lessons are Claude Code in action, enhancements with MCP (Model Context Protocol) servers, parallelizing Claude Code, and automated debugging. Computer Use gets two lessons: one titled "Computer Use" and another titled "How Computer Use works". The module's closing lesson is about the qualities of agents.